The Files API is a feature of the Anthropic API that offers an alternative way to handle file uploads. Without it, a developer encodes an image or PDF as base64 data and places that data directly inside a message to Claude. With the Files API, the developer uploads the file ahead of time and then references it in later messages, so the encoded content does not have to sit in the message itself.